Priya is building a travel-booking assistant that shows Claude's reply on screen as it arrives. Ordinary sentences display fine, but whenever Claude fills in the arguments for her flight-search tool, her handler looks for a `text` value, finds nothing and throws an error.

Her code assumes that every streamed fragment has the same shape. A streaming response from the Claude Messages API has two types of content block delta, meaning an incremental update to one block of content. Text deltas carry a `text` field. Input JSON deltas carry a `partial_json` field. Both are partial updates, one to text and one to JSON input, so Priya's handler should check which type arrived and read the matching field.

This description comes from the evaluation log of the Claude Cookbook guide "Retrieval augmented generation", published July 2, 2024, and reflects the Claude documentation of that time.